**Q: Our app has a Stop button. If a user presses it while Claude is still working through tool calls, can my loop over the SDK tool runner bail out?**

Yes, an ordinary `break` statement does it. The Claude SDK tool runner (beta) is an iterable that yields Claude's messages, and you can end the loop at any iteration. You don't need to wait for Claude to return a message without a tool use. Here is a Python sketch in which `stop_requested()` is your own function:

```python
for message in runner:
    print(message.content)
    if stop_requested():
        break
```

The check runs each time the runner yields a message. Without a `break`, the runner continues until Claude stops requesting tools, or until it reaches `max_iterations` if you set that.